An always-on agent is not actually "always on." According to Anthropic's Claude Platform guide "Building always-on agents" (November 13, 2026), the name only describes the user experience. In operation, the agent follows a repeating cycle: a brief period of work, called a run, followed by a long stretch asleep. No tokens are spent while it sleeps. Once a run finishes, the agent goes back to sleep, and the cycle repeats indefinitely.